The Infrahub plugin for Claude Code, which supports developing on top of Infrahub, includes skills for ten areas, according to its listing in the claude.com plugin marketplace. In the order given there, these are schemas, objects, checks, generators, transforms, menus, data analysis, repo auditing, concept teaching, and ecosystem issue reporting.